**Worked Example: Completing the Concomitant Therapy Section**

Suppose a writer is drafting a hypothetical Phase 3 drug protocol with the NIH-FDA template found in the clinical-trial-protocol skill of Anthropic's anthropics/healthcare repository. Participants are allowed to continue some other medications, so Section 6.5, Concomitant Therapy, applies. Had it not applied, the writer would keep the heading and note it as not applicable.

The writer first rereads the inclusion/exclusion criteria, since Section 6.5 should be consistent with the medication restrictions listed there. A drug class that the criteria bar cannot appear here as freely permitted.

Next comes the data plan. The template asks what will be recorded about permitted medications, supplements, complementary and alternative therapies, treatments and/or procedures, and when. Drawing on its examples, the writer specifies collection at screening and at all study visits.

For definitions, the writer adapts the bracketed example text, which is offered as a guide to customize. It treats a prescription medication as one that only a properly authorized/licensed clinician can prescribe, and it names three categories for reporting in the Case Report Form (CRF): concomitant prescription medications, over-the-counter medications and supplements.

One analytical task remains. The template wants a description of how allowed therapy might influence the outcome, with drug-drug interaction and direct effects on the study endpoints as its examples. The writer explains any such pathway for the permitted medications, then describes how the independent effects of the concomitant therapy and the study intervention could be ascertained.

Finally, the italic instructional text is deleted, as the template directs. According to the skill's README, a generated protocol does not substitute for professional biostatistician review, FDA Pre-Submission meetings or legal review.